**The `ModelPicker` keybinding context**

`ModelPicker` is the Claude Code keybinding context for the model picker, and it offers three actions. `modelPicker:decreaseEffort`, bound to Left by default, lowers the effort level. `modelPicker:increaseEffort`, bound to Right by default, raises it. `modelPicker:thisSessionOnly`, bound to s by default, applies the highlighted model to the current session only. Any of them can be given a different key in a `ModelPicker` block of `~/.claude/keybindings.json`.